**What does the Python call to start a dream look like?**

*I've got a memory store ID and two session IDs ready.*

Call `client.beta.dreams.create` in the Python SDK. A dream is the Claude Managed Agents job (research preview) that produces a reorganized memory store from an existing store and past sessions:

```python
dream = client.beta.dreams.create(
    inputs=[
        {"type": "memory_store", "memory_store_id": store_id},
        {"type": "sessions", "session_ids": [session_a, session_b]},
    ],
    model="claude-opus-5-6",
    instructions="Focus on coding-style preferences; ignore one-off debugging notes.",
)
print(dream.id)  # drm_01...
```

Both inputs go in the `inputs` list, each labeled by `type`. The store entry carries `memory_store_id`, and the sessions entry carries a `session_ids` array. Here `claude-opus-5-6` runs the dreaming pipeline. You can omit `instructions`, which is optional and steers the process.